**Q: Our team reaches Claude through Microsoft Foundry, not directly through Anthropic. I assumed fast mode was only on the first-party API. Are we locked out?**

Not for Claude Opus 5.5. As of October 15, 2026, fast mode for Claude Opus 5.5 is available on Claude in Microsoft Foundry, for deployments hosted on Azure. So check two things on your side: that the model you deployed is Claude Opus 5.5, and that the deployment is an Azure-hosted one.

That same date is when fast mode for Claude Opus 5.5 came out of research preview. Claude Opus 5 and Claude Opus 4.8 still have fast mode as a research preview, and the Microsoft Foundry announcement names only Claude Opus 5.5.